To keep a forward proxy from intercepting TLS on an MCP tunnel client's relay traffic in Claude Enterprise without loosening controls elsewhere, combine two conditions in one rule. The destinations are `elm.relay.anthropic.com` and `maple.relay.anthropic.com`. The origin is restricted to the egress addresses of the tunnel stack, so inspection and Tenant Restrictions continue to apply to other machines. This configuration is known as exempting the tunnel client.